`<owner>-<repo>` is the name of the folder through which Claude Code downloads a plugin marketplace added from a `github` source. For `acme/x-tools` the folder is `acme-x-tools`, whatever the marketplace's own `name` is. While that marketplace is registered under a name other than `acme-x-tools`, `claude plugin marketplace add` refuses a different marketplace named `acme-x-tools` after downloading it, reporting `Can't use the marketplace name "acme-x-tools"`. The check requires Claude Code v2.1.290 or later.